**Q: Now that our Claude Managed Agents environment is self-hosted, I plan to delete the domain lists from the agent. Our own network rules cover everything, right?**

Keep the lists. Self-hosting puts the file and bash tools on your worker, but `web_search` and `web_fetch` still run on Anthropic's servers, and a self-hosted environment does not limit what they reach. To control them, set `allowed_domains` or `blocked_domains` (one or the other per entry) on each tool's `configs` entry:

```json
{
  "type": "agent_toolset_20260401",
  "default_config": { "permission_policy": { "type": "auto" } },
  "configs": [
    { "type": "web_search", "name": "web_search", "enabled": true, "allowed_domains": ["arxiv.org"] },
    { "type": "web_fetch", "name": "web_fetch", "enabled": true, "allowed_domains": ["arxiv.org"] }
  ]
}
```

With this configuration, `arxiv.org` is the only listed domain for both tools, even though neither runs on your infrastructure.